Tomasz built a chart of how much repeated context gets reused across his company's Claude calls in PowerPoint. For some calls the fields are missing, and he suspects someone turned reuse off.

The Claude for M365 add-in requests prompt caching on every model call. His organization sends add-in traces to a custom OpenTelemetry collector, which is available to Claude Enterprise organizations and to direct-provider deployments on Amazon Bedrock, Google Cloud Vertex AI, Microsoft Foundry, or an LLM gateway. The `agent.stream` span, one per model call of the main conversation, has two cache attributes: `cache_read_tokens` for tokens served from the prompt cache and `cache_creation_tokens` for tokens written to it.

Both values are copied from the provider's response. When the provider does not return them, the add-in omits the attributes, so Tomasz's chart should treat a missing field as unreported.